Scheduling a callback on a Zoom Contact Center queue, batch creating queues with a template and batch deleting queues all share one classic OAuth scope in the Zoom plugin's reference in anthropics/knowledge-work-plugins. The same entry includes single-queue create, update and delete; assignment and unassignment of agents, supervisors, teams, dispositions and disposition sets; updates to a queue's operating hours and interrupt settings; and assigning or removing inbox access queues. It even lists Create business hours and Create a closure set. The scope is `contact_center_queue:write:admin`.